**Why some skills are missing from the usage report**

A data engineer named Lena wants a list of everything in her Claude Code setup that she installed and then forgot. She runs `/skill-doctor`, the command that reports the context cost and usage of skills (`SKILL.md` instruction files), and notices that `/debug` and `/code-review` aren't on it.

Their absence is expected. The report covers the skills in the session other than bundled skills, which ship with Claude Code, and enterprise skills. For the rest, it gives Lena three things she can act on:

- a flag on each listed skill that has never been invoked
- the place where she can turn those skills off
- a list of plugins she hasn't used recently

`/skill-doctor` needs Claude Code v2.1.252 or later, must run in the terminal on the session's machine rather than over Remote Control, and is unavailable in sessions that skip feature-flag fetching.